**Q: I keep seeing "Server Card" in MCP discussions. What is that, exactly?**

An MCP Server Card is a publicly accessible, read-only metadata document, served over HTTP, that describes a remote Model Context Protocol (MCP) server. A client reads it before connecting and learns that the server exists, where to connect, and which transports and protocol versions the server supports.

The extension was chartered by SEP-2127, an Extensions Track proposal created on 2026-01-21. That proposal has reached Final status and is kept as a historical record of the design as accepted, so it doesn't reflect later protocol changes. Implementers should follow the current, versioned extension specification instead of the historical snapshot.